Application code sometimes wants a tool's output as data it can work with itself, for instance to count how many entries came back. The Python client in the 2026-07-28 Model Context Protocol (MCP) client tutorial does this after each call that goes through: when the data is a list, it shows the user the tool's name and the item count, and when it isn't a list, that line is skipped. In Python MCP SDK 2.4.0 or higher, this data sits in the tool result's `structured_content` attribute.

```python
result = await self.client.call_tool(tool_use.name, tool_use.input)
if isinstance(result.structured_content, list):
    final_text.append(f"[{tool_use.name} returned {len(result.structured_content)} items]")
```